**The `description` field of an Agent Skill**

`description` is a required field in the SKILL.md frontmatter, the YAML block that configures an Agent Skill in Claude Code. It tells Claude when to use the skill and may run to a maximum of 1,024 characters. Among the frontmatter fields it is the most important one, because Claude relies on it for matching: this text is what Claude uses to decide whether the skill is relevant to a request.